**After updating Claude Code, word editing in the prompt feels like Bash, and my `keybindingFlavor` setting seems dead. Is that deliberate?**

It is. Claude Code 2.1.261 changed the prompt's word-editing keys to match Bash, and `keybindingFlavor` no longer has any effect from that release.

The keys behave as follows:

- Ctrl+W deletes back to whitespace.
- Alt+F and Alt+D stop at the end of a word.
- Punctuation separates words.

Because the setting is now inert, editing `keybindingFlavor` won't alter how these keys work in the Claude Code prompt, and the Bash-style behavior is what applies.